Claude Sonnet 5 accepts two kinds of input, text and images, and produces one kind of output, text. Its knowledge is described by two cutoffs that happen to coincide. The training data cutoff is January 2026. The reliable knowledge cutoff, defined as the date through which the model's knowledge is most extensive and reliable, is January 2026 as well.